A backend engineer at a fitness-coaching startup is told that the mobile team needs "something from the server" before an Android client can use Zoom video. He wants to know what sits on his side and in what order the pieces connect.

The Android Video SDK architecture in the partner-built Zoom plugin for Claude (in Anthropic's knowledge-work-plugins GitHub repository) lays out the token path in three hops. The app's Session ViewModel/Controller, the component between the UI and the SDK, calls a Token API. The Token API calls a server-side JWT signer, the part that signs the JSON Web Token. The signer uses the Video SDK app credentials. So the controller calls the Token API, and the only component connected to the credentials is the signer on the server. This matches the plugin's guidance to keep token creation strictly backend-side.